With an issuer URL of `https://agents.example.com`, an MCP gateway that verifies agent JWTs from self-hosted Claude Managed Agents looks for public keys at `https://agents.example.com/.well-known/jwks.json`. The gateway reads `kid` from the header of the incoming token and uses the published key that has the same ID. RSA keys go with the algorithm `RS256`. That location follows the pattern `<issuer>/.well-known/jwks.json` and has one exception: the Managed Agents server can name a different URL for the key set through its `jwks_uri` setting.